tres-onboarding, the skill in the TRES Finance plugin for Claude Code that runs a full 8-step onboarding of a new entity, has two dependencies. It needs the TRES Finance MCP connector, and it needs every sub-skill that it invokes along the way, such as tres-wallets-upload and tres-data-collection-commit. Its frontmatter states this directly:

```yaml
compatibility: "Requires TRES Finance MCP connector and all sub-skills listed below"
```